**Q: How much evidence on comparable devices does Anthropic's clinical-trial-protocol skill put into a protocol, and of what kind?**

It asks for 3-5 published studies, cited from the skill's Step 1 clinical research, and several other kinds of evidence. The material goes in Clinical Experience with Predicate/Similar Devices, the fourth part of the Device Background in this skill from Anthropic's healthcare plugin. A predicate is the device that a 510(k) device is compared with.

Alongside the published studies, Claude is told to include real-world experience, namely registry data and post-market surveillance. The part also reports efficacy outcomes and the safety profile, as well as adverse event rates and device complications from the predicate. It ends with the gaps in evidence that the new study addresses.